**What do I put inside this union struct?**

*Bit lost. My Go handler for Claude's tool runner has to return something called `BetaToolResultBlockParamContentUnion`. All I want to send is a short text answer, or sometimes a sum.*

Fill in one field, `OfText`. In the Go SDK's beta tool runner, a handler is the function that runs when Claude calls your tool. To reply with text, point `OfText` at an `anthropic.BetaTextBlockParam` whose `Text` holds your string, and give `nil` as the error value.

```go
return anthropic.BetaToolResultBlockParamContentUnion{
	OfText: &anthropic.BetaTextBlockParam{Text: "20°C, Sunny"},
}, nil
```

A sum takes one extra step, since a number has to be encoded as a string before it is returned. With integer input fields `A` and `B`, format the result first:

```go
return anthropic.BetaToolResultBlockParamContentUnion{
	OfText: &anthropic.BetaTextBlockParam{Text: fmt.Sprintf("%d", input.A+input.B)},
}, nil
```